At least one chart or table on every page, with the table of contents as the only exception, is the standard for an initiation report drafted with Anthropic's initiating-coverage skill. The report aims for 20-30+ charts in total, and they should sit inside the text rather than being collected on pages of their own. The skill's equity research report template, published in the anthropics/financial-services GitHub repository, labels this placement rule its critical principle.